**Can I manage Claude Desktop's own settings from the Claude apps gateway? I was going to paste our whole MDM config in, `bootstrapUrl` and all.**

You can set them from the gateway, but don't paste everything. Add the optional `desktop` block next to `cli` in a policy, and write settings from Claude Desktop's managed configuration reference as flat key names:

```yaml
managed:
  policies:
    - match: {}
      desktop:
        disableAutoUpdates: true
```

Remove any key that Claude Desktop reads only from MDM or local files. `bootstrapUrl` is one of those, and the gateway rejects such keys at boot. That setting belongs in Claude Desktop's managed configuration, where it points at `<listen.public_url>/user/bootstrap`.